**My OS reports the mouse at display pixels, but Claude sees smaller screenshots. What should the TypeScript conversion look like?**

Scale the position down before `cursor_position` returns it. In a driver for the beta computer toolset in the Anthropic TypeScript SDK:

```typescript
const SCREENSHOT_SIZE = { width: 1280, height: 720 };
const DISPLAY_SIZE = { width: 2560, height: 1440 };

function toScreenshot(x: number, y: number): [number, number] {
  return [
    Math.floor((x * SCREENSHOT_SIZE.width) / DISPLAY_SIZE.width),
    Math.floor((y * SCREENSHOT_SIZE.height) / DISPLAY_SIZE.height)
  ];
}
```

A mouse at display pixel (2000, 1000) is reported as `[1000, 500]`. You also need the inverse helper, `toDisplay()`, for the points Claude sends. That one validates its input: for a point outside the screenshot it throws `new ToolError(...)`, with `ToolError` imported from `@anthropic-ai/sdk/helpers/beta/toolsets`.